Backing from one Lead Maintainer is enough for a Model Context Protocol (MCP) group, but backing from one Core Maintainer alone is not: that route takes a minimum of two Core Maintainers. Both titles are org-wide roles on the MCP Contributor Ladder. The backing covers the group together with its leadership, for Working Groups and Interest Groups alike. This is the sponsorship rule of SEP-2149, "MCP Group Governance and Charter Template", created 2025-01-15 and retained at Final status as a historical record.